**Finding the oldest item in an environment's work stream**

The timestamp of the oldest item in an environment's work stream, whether that item is queued or pending, is part of the Claude API's work queue statistics. It arrives as an RFC 3339 string, and an empty stream produces null in its place, so client code needs to handle both cases. The beta endpoint `GET /v1/environments/{environment_id}/work/stats` (Get Queue Statistics) delivers this value in its `BetaSelfHostedWorkQueueStats` response under the name `oldest_queued_at`.